Mateus administers Google Cloud for an agricultural research group. He wants Claude to query the group's cloud resources from Slack, and he first thinks of reusing the workforce identity pool through which staff already sign in. He also has only the provider's short name in his notes.

Claude Tag's federated agent access supports Google Cloud identities for Claude in Slack channels, but workforce identity pools aren't supported. Mateus needs a provider in a workload identity pool. The **Workload identity provider** field takes that provider's full resource name, under a numeric project:

```
//iam.googleapis.com/projects/<number>/locations/global/workloadIdentityPools/<pool>/providers/<provider>
```

He replaces `<number>` with the project's number, then fills in the names of the pool and the provider. The short name alone isn't enough, because the field requires the whole resource name.